**Q: I have a job in claude-agent-sdk-python that really can't use the firewall runner or auto permission mode, and the hardening check is failing. What's the approved way out?**

Record an exemption. The CLAUDE.md file of anthropics/claude-agent-sdk-python says that a job unable to meet the firewall-runner protection (`runs-on: ubuntu-24.04-firewall`) or the auto-permission-mode protection (`--permission-mode auto`) is added, together with the reason, to the matching exemption table in `.github/scripts/check_workflow_hardening.py`.

One of the tables carries an extra condition. A job listed in `EXEMPT_FROM_AUTO_MODE` must set no permission mode at all, so it cannot pick a different mode in place of auto.

Getting around the check itself is ruled out. CLAUDE.md states: "Do not skip or weaken the check."